**Can I design my MCP App so that the Artifacts page in Claude is the only way in?**

Don't. Keep the app working without a global entry point, the mark on a connector's tool that lets Claude list the app on the **Artifacts** page. An organization may not have access to entry points, and Claude gives no error when it doesn't list an app.

Other limits hide entry points too, such as a connector installed from a Community listing or an account without the unified chat and Cowork experience. Outside those limits, people open your app by asking Claude for it in a conversation. Write the marked tool's `description` for conversations as well, since Claude can call the same tool there when the connector is turned on.